**I edited `MODERNIZATION_BRIEF.md` by hand. Will `modernize-transform` treat it as a loose suggestion and re-plan when something doesn't fit?**

No, the brief is binding. When `MODERNIZATION_BRIEF.md` exists, the Code Modernization plugin's `modernize-transform` command tells Claude to find the phase whose `Command:` is this one and whose `Modules:` include the module being transformed. That phase's scope, entry criteria, exit criteria and any edits you made must all be followed. If an entry criterion is not yet met, Claude treats it as the next step, and the instruction reads "meet it, never re-plan around it". When no phase covers the module, Claude is told to stop and ask you which phase this is.